A car-parts catalog has a fitment-lookup agent whose model settings include an `inference_geo` value, which the team thinks of as permanent. A new feature lets staff pick the model for one lookup, and the backend sends only the model ID.

That request removes the pin for the run. With Claude Managed Agents (beta), a session created in the `agent_with_overrides` form can replace `model`, and an override that omits `inference_geo` clears the agent's pin for that session. An `inference_geo` written inside the override is applied, so the backend must include it there each time:

```json
{
  "agent": {
    "type": "agent_with_overrides",
    "id": "agent_abc123",
    "model": {
      "id": "claude-opus-5-6",
      "inference_geo": "<the agent's value>"
    }
  },
  "environment_id": "env_abc123"
}
```

A bare string such as `"model": "claude-opus-5-6"` has no room for the field, so the object form is needed.